**`client.Beta` in Anthropic's Go SDK**

`client.Beta` is the namespace for beta methods in Anthropic's Go SDK. It contains services such as `client.Beta.Models`, `client.Beta.Messages`, `client.Beta.Messages.Batches` and `client.Beta.Agents`, whose parameter and response types carry a `Beta` prefix. `client.Beta.Messages.New` shows the pattern: it calls POST /v1/messages, the same path as `client.Messages.New`, yet takes `anthropic.BetaMessageNewParams` and returns `*anthropic.BetaMessage` in place of `anthropic.MessageNewParams` and `*anthropic.Message`.

```go
client.Messages.New(ctx context.Context, params anthropic.MessageNewParams) (*anthropic.Message, error)
client.Beta.Messages.New(ctx context.Context, params anthropic.BetaMessageNewParams) (*anthropic.BetaMessage, error)
```